When a customer's executive sponsor leaves, the rule in the Agent SDK workshop's account-intelligence breakout from Anthropic is to act at once: find and cultivate a new champion ahead of the renewal conversation instead of waiting for usage to drop. Usage lags, while a sponsor's exit predicts churn earlier, so the departure counts as the top leading indicator no matter how good the usage numbers are. The agent finds this rule in the playbook named `kb-churn-signals`.